An effective date, threshold, citation or requirement drawn from model knowledge or an unverified source has to be marked where it appears in the proposed policy wording, and not merely mentioned in the memo around it. Anthropic's regulatory-legal plugin marks these items with a `[verify]` tag placed inside the redraft. Carrying those tags through is one of the hard guardrails of the `/policy-redraft` skill in the anthropics/claude-for-legal repository.